The Benchling integration is connected by an individual Claude user in three steps:

1. Navigate to Settings > Connectors.
2. Click "Connect".
3. Follow the instructions to authenticate with the Benchling account.

Access is limited to Benchling customers with Benchling AI (Deep Research) enabled in their tenant, API access (V3 APIs, including the AI Agents endpoint), and Benchling remote MCP enabled for their tenant.